**Q: Is there a way to give a Claude Tag channel a fresh configuration without Claude losing its memory and sessions there?**

Yes: clear the channel's settings one and all, rather than removing the channel. In the Claude Tag API (beta, Claude Enterprise organizations only), that resets the channel while keeping its sessions and memory. Leave the reply mode out, because a reply mode can't be cleared. If the request comes back with `runner_pool_restricted`, drop the environment setting from it and send it again. Once reset, the channel inherits whether Claude is on, and its own Bundle attachments stay until you detach each one.